**Progress update blocks: position, streaming and early stops**

A progress update, part of the thinking feature on Claude Platform, arrives as a block inside a Claude API response, on the models that write such updates. Defined rules cover where these blocks sit in the response and how they stream. A third concern falls on the application: some responses stop early, and code that reads progress updates needs a way to handle them. A reader for these blocks thus has three jobs, which are locating the blocks, consuming them as they stream, and coping with a response that stops early.